**Q: A colleague told me that declining balance is the depreciation method most companies use for financial reporting, and that Anthropic's finance plugin says so. True?**

That is mistaken. The journal-entry-prep skill in Anthropic's Finance & Accounting plugin, in the anthropics/knowledge-work-plugins repository, calls straight-line the most common method for financial reporting. It describes three methods in total:

- **Straight-line:** (Cost - Salvage) / Useful life.
- **Declining balance:** an accelerated method that applies a fixed rate to net book value.
- **Units of production:** depreciation based on actual usage or output versus the total expected.

Declining balance is therefore one of the listed options, described as accelerated, while the "most common for financial reporting" label belongs to straight-line.